Five operations cover the handling of client matters in the ip-legal plugin from Anthropic's claude-for-legal repository: opening a workspace with a short intake, viewing matters with status and an active flag, choosing the active matter, archiving a matter, and detaching to work at practice level only. In that order, they map to five subcommands of the matter-workspace skill, where `<slug>` identifies the matter:

```
/ip-legal:matter-workspace new <slug>
/ip-legal:matter-workspace list
/ip-legal:matter-workspace switch <slug>
/ip-legal:matter-workspace close <slug>
/ip-legal:matter-workspace none
```